# Support reply: "Our payments dashboard from Claude Sonnet 5 looks wrong for finance"

**The customer wrote:** "We asked Claude Sonnet 5 for a payments dashboard and left the look open. The style didn't suit a fintech product. We replied 'don't use that color' and got another palette, which then repeated on each run."

**Reply:**

Both things you saw are known patterns. Given an open-ended frontend or design brief, Claude Sonnet 5 might fall back on one consistent visual style. That style reads well for some briefs, but it can fit dashboards, fintech, dev tools, healthcare and enterprise apps poorly. A generic correction such as yours, or "make it clean and minimal," tends to swap one fixed palette for another without producing variety.

Two methods work reliably. If your team already knows the look it wants, write it out as a concrete specification, and Claude Sonnet 5 will follow it precisely. If the look is undecided, have the model offer choices first:

```text
Before building, propose 4 distinct visual directions tailored to this brief (each as: bg hex / accent hex / typeface, plus a one-line rationale). Ask the user to pick one, then implement only that direction.
```

This prompt breaks the default and leaves the decision with your designer. It is also the recommended route to meaningfully different directions from run to run, because Claude Sonnet 5 does not accept `temperature`.

Either method pairs well with a short `<frontend_aesthetics>` block in the system prompt, a directive that tells the model to avoid generic fonts, color schemes and layouts. For a fuller treatment, read the frontend-design skill at `plugins/frontend-design/skills/frontend-design/SKILL.md` in the anthropics/claude-code repository on GitHub.